Analysts on Wen's team use the Claude desktop app to work on remote servers, where they often open generated HTML reports. Wen, their IT lead, wants those files to open without any embedded JavaScript running, while ordinary web browsing in the app keeps working.

The managed-only setting `disableRemotePreviewScripts` fits this need. It applies to HTML files opened in an SSH or WSL session in the desktop app. With `true`, previews in the Browser pane don't run scripts, and the **Files** pane opens those sessions' HTML files as code. External browsing in the Browser pane is unaffected.

```json
{
  "disableRemotePreviewScripts": true
}
```

Wen adds it to the organization's managed settings as the JSON Boolean `true`. The Browser pane behavior needs Claude Desktop v5.1231.0 or later, and the file pane behavior needs v7.37095.0 or later.